A backend developer calculates average cost per call for a weekly report. After he split spending into components, his division started failing because the call count came back null. In the legacy Claude Enterprise cost report, `GET /v1/organizations/analytics/cost_report`, the `requests` field is the number of API requests in a row's scope. It is null whenever `group_by` includes `cost_type` or `token_type`, because the count has no per-component attribution. He should read it from the ungrouped response, which takes a second request.

One more detail affects his average. For sandbox or code-execution events, `requests` counts execution spans rather than HTTP requests, and those rows appear with `product: null`.

The endpoint is available on a Claude Enterprise plan with an API key that has the `read:analytics` scope. New integrations should be built on `GET /v1/organizations/analytics/cost` instead.